**Q: The Claude contextual retrieval cookbook is all source code. My documents are course materials and company policies. Is it still relevant?**

Yes. The Claude Cookbook guide "Enhancing RAG with contextual retrieval" (September 13, 2024) uses 9 codebases as its example knowledge base, but it states that the methods also apply to other data types, including internal company knowledge bases, financial and legal content, and educational content. That covers all three techniques: Contextual Embeddings (adding relevant context to each chunk before embedding), Contextual BM25 (using the same context in keyword search) and reranking (having a specialized model re-score retrieved candidates). The guide's Pass@k scores, such as 95.26% for the correct chunk appearing in the top 10 with reranking, were measured on the codebase dataset.